For many jobs, the default branch in a predictable directory is all an agent needs, and Claude Managed Agents (beta) delivers exactly that at `/workspace/<repo-name>` when neither a location nor a revision is specified. The two settings being skipped are `mount_path` and `checkout`. What cannot be skipped on a `github_repository` resource is `type`, the repository's `url` and the `authorization_token`, as this Python SDK entry shows:

```python
resources=[{
    "type": "github_repository",
    "url": "https://github.com/owner/repo",
    "authorization_token": os.environ["GITHUB_TOKEN"],
}]
```